When a Workload Identity Federation issuer on Claude Platform is refused with `400 invalid_request_error` and a message such as `issuer_url: url must use https scheme`, the text before the colon identifies the offending field. The possible causes are a scheme other than `https`, a port other than `443` (stated or implied by default), an IP literal as host, or a host that is not a public DNS name resolving to public IP addresses. These checks cover `issuer_url`, `jwks.discovery_base` and `jwks.url`, and only for URLs that Anthropic connects to.